A QA tester at a furniture retailer has a Claude Code rule that loads and is switched on, yet it ignores text he is sure it should catch. He suspects the long regular expression he wrapped in quotation marks.

The README for hookify, the rule-based hook plugin in Anthropic's claude-plugins-official repository, gives three pieces of advice for a pattern that does not match. Hookify patterns use Python regex syntax, so the first is to test the regex directly in Python:

```bash
python3 -c "import re; print(re.search(r'pattern', 'text'))"
```

He swaps in his own expression for `pattern` and a sample string for `text`. The second is to use unquoted patterns in the YAML frontmatter, which avoids escaping issues, as in `pattern: rm\s+-rf`. The third is to start simple and then add complexity, so he cuts the expression down to one piece that matches and rebuilds it step by step.